**Q: A working group Lead closed my MCP proposal. Are they even allowed to do that, and is it final?**

Yes, they are allowed to, but you can appeal. In the Model Context Protocol (MCP) project, triaging Specification Enhancement Proposals (SEPs) within the group's scope is one of a working group Lead's duties, and so is closing the ones that do not fit the roadmap. The Lead must give a written rationale on the pull request, so look there first for the reasoning behind the closure. If you disagree with it, you as the SEP's author may appeal the closure to the Core Maintainers.